Employees of a fleet-tracking software vendor ask Claude about ARR one minute and feature adoption the next. Notes on each BigQuery dataset already exist as separate files, but nothing tells Claude which file covers which subject.

In an Agent Skill, that job falls to `SKILL.md`, the overview and navigation file that Claude reads before opening reference files as needed. Anthropic's BigQuery Data Analysis example Skill lists topics beside each file:

```markdown
**Finance**: Revenue, ARR, billing → See [reference/finance.md](reference/finance.md)
**Sales**: Opportunities, pipeline, accounts → See [reference/sales.md](reference/sales.md)
**Product**: API usage, features, adoption → See [reference/product.md](reference/product.md)
**Marketing**: Campaigns, attribution, email → See [reference/marketing.md](reference/marketing.md)
```

An ARR question maps to `reference/finance.md`, and an adoption question to `reference/product.md`. The same `SKILL.md` has a "Quick search" part offering `grep -i` commands for finding specific metrics:

```bash
grep -i "revenue" reference/finance.md
grep -i "pipeline" reference/sales.md
grep -i "api usage" reference/product.md
```